"We're on Foundry" is all a retailer told the contractor building its price-monitoring agent. The contractor plans to have Claude Fable 5.2 track a token allowance while it crawls competitor listings, and needs one more detail first: the hosting. Task budgets, the beta Messages API feature set through `output_config.task_budget` with the `task-budgets-2026-03-13` header, have two different model lists on Microsoft Foundry. Hosted on Anthropic, Foundry lists 14 models, among them the Fable and Mythos models (without Mythos Preview), Claude Opus 5.6 and Claude Opus 4.7. Hosted on Azure, it lists six: Claude Opus 5.5, Opus 5, Opus 4.8, Sonnet 5.6, Sonnet 5.5 and Haiku 5.5. Fable 5.2 is covered only under Anthropic hosting; under Azure hosting the contractor would switch to one of the six.